**Once I've swapped the model ID from Claude Fable 5.1 to Claude Fable 5.2 and nothing errors, am I done?**

Some tuning work remains after this change:

```python
model = "claude-fable-5-1"  # Before
model = "claude-fable-5-2"  # After
```

First, repeat your effort sweep, which means comparing effort levels (the setting for how deeply the model thinks) on your own evals. Second, take new baselines for cost and latency. Third, review the system prompts, skills, and other instructions that you carry over from earlier models.

That review can turn up instructions that stopped working. Claude Fable 5.1 usually follows a line such as "answer directly without deliberating," but in Anthropic's testing it didn't stop Claude Fable 5.2 from thinking at `medium` effort and above.